A freelance web developer has taken over an unfamiliar project from a client. She wants an assistant that does more than suggest the next line of code. It should grasp how the project fits together, make changes to the files itself, and run things in the course of the work.

Claude Code is Anthropic's agentic coding tool, and it covers those three needs: it understands a codebase, edits files and runs commands. "Agentic" marks the difference from basic code completion. Anthropic's article "How to scale agentic coding across your engineering organization" describes agentic coding tools as understanding broader context and handling multi-step tasks. To give Claude Code the particulars of her project, she can write a CLAUDE.md file, which documents repository conventions, environment setup and project-specific behaviors.